Someone altered which roles are exempt from AI security server checks, and you want the record. In Claude Enterprise Inference hooks, only a person with identity management permission can change exclusions, and the organization's Activity Feed logs each change, alongside changes to **Inspect** and to the inspected roles. Exclusion edits appear there as role permission changes named `rbac_role_permission_added` or `rbac_role_permission_removed`.